A real estate search app runs a series of tool calls for each request: listings, school districts, commute times. Users stare at a spinner meanwhile. The developer wants a short line such as "Checking commute times" and has been trimming Claude's reasoning text to fake one, though the product team wants no reasoning displayed at all.

Progress updates are the Claude Platform feature for this case. They fit when users should see a status line between tool calls and the screen should carry no reasoning. Interleaved thinking, Claude's thinking between tool calls, does a different job: it lets Claude reason about a result before its next call or its answer. The developer should build the status line on progress updates and stop repurposing thinking blocks for it.